At most 1500 words plus tables is the length allowed for the synthesis of a single report section in the Clinical Trial Forecast skill. Within that limit the agent must set out current beliefs, the supporting figures, disagreements among sources and unresolved matters, in a document that is complete, well cited and readable on its own. The result is written as a rewrite of `knowledge/{{section}}.md`, where `{{section}}` is a template placeholder. The limit and the required contents are set by the skill's integrator prompt in Anthropic's anthropics/life-sciences repository.